**How entries leave the preview dictionary**

Each draft that a Python client stores while previewing Claude Managed Agents (beta) text has two exits. On a turn that completes normally, the authoritative message arrives and takes the draft's place, with `accumulate_managed_agents_event(previews.pop(event.id, None), event)` running on the buffered `agent.message`. An error or interruption may mean that message never comes. The model request still ends, no further deltas follow, and the client closes leftover drafts and empties the map with `previews.clear()`. The event that prompts this cleanup is `span.model_request_end`.

```python
if event.type == "span.model_request_end":
    previews.clear()
```